**When I reload a saved chat, I convert its images to a smaller format to speed up uploads. Same pictures, so no harm, right?**

There is harm on Claude models with preserved thinking. Re-encoding an image your code already sent changes an earlier message, and the thinking that came after it becomes invalid. Shortening or clearing an earlier tool result has the same effect. The request then fails the prefix check, which covers the content that came before each thinking block, and it can get a 400 error.

Move the conversion to the start of the pipeline. Downscale the image or cut the tool output before its first trip to the Claude API, store that version, and resend it unchanged. If old tool results need to go later, clear them with context editing.